Claude works alongside StubHub's human agents to provide fast, accurate and policy-compliant support at scale, according to Anthropic's case study of the ticket marketplace. Timothy Addison, Engineering Org Chief of Staff at StubHub, said: "Claude handles the full customer journey for routine cases, from inquiry to resolution." He also said that customer service was "now becoming a core part of our product experience that enhances customer satisfaction."